The accessibility-review skill, from the Design plugin in Anthropic's knowledge-work-plugins repository, warns about the limits of its own WCAG 2.1 AA audit. Its tip on testing with real assistive technology reads: "My audit is a great start, but manual testing with VoiceOver/NVDA catches things I can't." VoiceOver and NVDA are the screen readers it names for such testing.